At Viktor's company, all model traffic passes through one central proxy that attaches AWS credentials itself. He is setting up Claude Code to reach Mantle, the Amazon Bedrock endpoint that serves Claude through the native Anthropic API shape, and wants the laptops to stop authenticating on their own.

This arrangement is an LLM gateway that injects credentials server-side, and Claude Code handles it with three environment variables:

```bash
export CLAUDE_CODE_USE_MANTLE=1
export CLAUDE_CODE_SKIP_MANTLE_AUTH=1
export ANTHROPIC_BEDROCK_MANTLE_BASE_URL=https://your-gateway.example.com
```

The first variable enables Mantle, and the last replaces the region-based URL with the gateway's address. `CLAUDE_CODE_SKIP_MANTLE_AUTH=1` disables client-side authentication, so requests leave Claude Code with no SigV4 signature and no `x-api-key` header. That setting fits only because the gateway supplies the AWS credentials. Windows users set the same three values in PowerShell, for example `$env:CLAUDE_CODE_SKIP_MANTLE_AUTH = "1"`.